**Q: When our identity provider handles sign-in for Claude connectors, does Anthropic decide what data the connector can see?**

Anthropic doesn't govern that. With IdP-managed auth, the option of Enterprise-managed auth (Team and Enterprise plans) in which your identity provider (IdP) signs users into connectors, Claude relays the authorization that your identity provider issues. Access decisions, scoping, and the data each connector can reach are governed by your identity provider's policies and by the connected service's permissions. Each connector is operated by a third party under its own terms, and so is your identity provider.